A computer science student wonders why a big security company would struggle to read an everyday document format in its own programming language. Surely someone had already written the code? Wiz's experience, told in Anthropic's customer story about its use of Claude Code, explains the gap. Wiz's entire codebase is written in Go, a language known for its memory safety and security properties, yet according to Wiz no adequate Go library existed for parsing PDF files. The reason lies in the format: the PDF specification is decades old and has hundreds of different implementations across applications and devices, which makes comprehensive parsing extremely complex. Wiz engineer Liron Levin described the usual answer online: "If you go to Reddit or any other blog, you will see tons of questions like 'how do I solve this in Go?' and they will tell you, you can't."